Privacy masking, in the customer support co-browsing guide of the partner-built Zoom plugin (anthropics/knowledge-work-plugins), is the Zoom Cobrowse feature that hides sensitive customer data from the agent who is viewing the customer's browser. The guide lists five things that get masked: Social Security numbers, credit card numbers, bank account numbers, passwords, and any field carrying the `.pii-mask` class.